Prompt injection can arrive inside content that comes from an outside system, for example in an event about a new email. An MCP client that wakes an agent on such events should therefore sanitize or sandbox the content ahead of passing it to a model, just as it would with the result of a tool call. The Beta MCP Events extension (`io.modelcontextprotocol/events`) states this as part of its security model by classifying event payloads as untrusted data.